Having answered every setup question, a team lead named Viktor notices that nobody asked him how often handoffs should happen. He does not want a guess to appear later as his decision.

At the end of Phase 2 (Interview), the `oncall-setup` skill in Anthropic's oncall-kit repository has Claude write the answers into `ONCALL.md` from `templates/ONCALL.md`, replacing every `{{...}}` placeholder. Some template fields are not covered by any interview block, such as handoff cadence and status-on-demand signals. Claude fills each with a sensible default, marks it `(proposed)` and lists it explicitly at the gate for confirmation. The skill forbids leaving blanks and forbids presenting a default as the user's decision.

At the gate, Claude posts the completed `ONCALL.md` diff and does not proceed. The human signs off the policy.